# Tabletop drill: restoring Anthropic's access to an EFS S3 bucket

A facilitator reads each prompt aloud, and the on-call group answers before seeing the expected response. The drill assumes Enterprise Frontier Safeguards (EFS, beta) with a customer-owned Amazon S3 bucket that receives Sealed Safety Data.

**Prompt 1: "No email has arrived and the status reads Active. Is the bucket fine?"**
Unknown. Look for fresh objects under `slab/` or `safeguards-data/slab/` while requests are going out. If the destination was selected only a few hours ago and nothing has arrived, the change might not be in effect yet.

**Prompt 2: "The IAM roles are gone. What is the goal?"**
Put them back exactly as they were, by the method that matches their origin.

**Prompt 3: "They came from CloudFormation."**
Contact the Anthropic account team at once. Updating the stack, deleting it, or launching a second stack for the bucket are all wrong answers.

**Prompt 4: "They came from Terraform."**
Open the same folder as before and run the apply command found in the header of the bucket's Terraform file, with unchanged region and values. Without the folder, contact the account team at once.

**Prompt 5: "A custom script made them."**
Reuse the role names, and take trust policies and permissions from the file that the **Connect storage** dialog provided. Without that file, contact the account team.

**Prompt 6: "One role was named `anthropic-efs-ingest`, and a different setup file is available."**
Ignore the other file. Setups with fixed role names are restored as they were, using the deployed file for reference.

**Prompt 7: "The roles and the bucket's KMS key are intact."**
Check whether an AWS organization policy now excludes Anthropic, and add Anthropic's AWS account if so. If the workspace has a customer-managed key, follow the separate procedure for a key that stops working.